When one Claude response contains several tool calls, their results go back together in one user turn. In a loop written by hand with the Anthropic Go SDK, you start an empty `[]anthropic.ContentBlockParamUnion`, add a result for each call, and append to the history once at the end. Expanding the slice with `...` works because of the variadic constructor `anthropic.NewUserMessage`.

```go
toolResults := []anthropic.ContentBlockParamUnion{}
// for each tool call in resp.Content:
//     toolResults = append(toolResults, anthropic.NewToolResultBlock(block.ID, result, false))
messages = append(messages, anthropic.NewUserMessage(toolResults...))
```